`capabilities.compaction` answers a narrower question than it may seem to. Read from the Models API with the beta header, it reports on-demand compaction (beta `compact-2026-09-04`) itself. It does not report the append-only form in which `thinking` blocks in the turns kept after compaction stay valid. The models and platforms for that form are named in the Availability section of `https://platform.claude.com/docs/en/build-with-claude/compaction-thinking-blocks`.